The Review Droid is one of Factory's key products, an AI system powered by Claude that automates the code review process. Once deployed, it analyzes pull requests, provides contextualization, leaves inline comments and helps other reviewers understand the changes. Anthropic's case study on Factory describes it as reducing the time engineers spend on routine tasks.